Something about a nutrition study bothers a dietitian who runs her clinic's journal club. She can't point to a single wrong number, but she suspects that the analysis has deeper trouble than a mismatched average.

When she asks Claude in Claude.ai to verify the paper's statistics against its raw data files, she can also ask it to flag problems it notices along the way. After uploading the manuscript and the data, she adds this to her request:

```
Flag any problems you notice - things like using wrong tests for the data
type, sample sizes that don't add up, or p-values that seem mathematically
questionable.
```

Those three kinds of problem give Claude concrete targets beyond comparing reported values with recalculated ones. Her own knowledge of the field then helps her judge whether a flagged item is a real error or a misunderstanding of field-specific practice.